**Call counts and durability in the advisor timing block**

The suggested timing block for Claude's beta advisor tool (`advisor_20260301`) scales calls to task length. On tasks longer than a few steps, the executor model calls the advisor at least once before committing to an approach and once before declaring done. Short reactive tasks need no repeated calls, because most of the value comes from the first. Before the completion call, the executor writes the file, saves the result or commits the change, since the call takes time and the session could end during it.